Staying on a 4.x Claude model does not rule out summarizing a conversation at a time the application selects. An app on `claude-sonnet-4-6` can do it, and so can one on `claude-opus-4-8`, `claude-opus-4-7` or `claude-opus-4-6`. Those four are the 4.x models supported by on-demand compaction, the Claude API beta that is switched on with `compact-2026-09-04`.